tres-wallets-upload is a skill in the TRES Finance plugin for Claude Code, found in the anthropics/claude-plugins-community repository on GitHub. It uploads and onboards multiple on-chain wallets or exchange accounts into Tres Finance. The wallets can come from a CSV or Excel file, or the user can type them in by hand. According to its description, the skill should trigger whenever someone wants to add, onboard, import, upload or ingest wallets, or connect exchanges into Tres, including any request to "add wallets to Tres".